**Saving your own typed code before leaving the app**

To preserve code you entered by hand in Claude Science app chats, export it one chat at a time while the standalone app still lets you in. From the chat's menu pick **View notebook** and then **.ipynb**, which downloads a zip file. Plots are missing from those notebooks. The export matters because Notebook code and its printed output aren't added to Claude, apart from code kept in the record of how a saved file was made.